**Q: I thought new Opus releases were only reachable through Anthropic's own API. Where else can I run Claude Opus 5.6?**

A: The Claude API is one of six places. Claude Opus 5.6 is available on:

1. Claude API
2. Amazon Bedrock (bedrock-runtime)
3. Claude Platform on AWS
4. Claude Models on Google Cloud (Google managed)
5. Claude Models on Google Cloud (Anthropic managed)
6. Microsoft Foundry

Foundry comes with a condition: Claude Opus 5.6 requires the **Hosted on Anthropic** hosting option there. If you go through any cloud platform, also check the model-specific data retention requirements first, since this model needs 30-day retention unless your organization is eligible to use it with zero data retention.